build-frontend is a skill in the Agility CMS plugin for Claude that builds or fixes a website front end that reads its content from Agility CMS. Its description covers fetching content and pages, and rendering components, linked lists, images and rich text. It also covers caching, along with revalidation when content is published.